**Q: I want 15-minute breakout sessions in my Zoom Windows Meeting SDK app, with a warning before they end. I assume the timer takes seconds, so I should pass 900?**

No. The `timerDuration` field of the `BOOption` struct is in minutes, and the breakout rooms example in the Zoom plugin (Anthropic's knowledge-work-plugins repository) sets it to 15 for a 15-minute session. Two other fields go with it: `IsBOTimerEnabled` turns the timer on, and `IsTimerAutoStopBOEnabled` closes the rooms automatically when the timer ends. The warning is a separate field, `countdown`, and the value `BOStopCountdown_Seconds_60` gives a 60-second warning before the rooms close. You apply the struct through the Creator interface, `IBOCreator`.

```cpp
BOOption option;
option.IsBOTimerEnabled = true;
option.timerDuration = 15;  // 15 minutes
option.IsTimerAutoStopBOEnabled = true;  // Auto-close after timer
option.countdown = BOStopCountdown_Seconds_60;  // 60 second warning

bool success = creator->SetBOOption(option);
```